**A teammate on my network can't reach the MCP Inspector running on my laptop. Is something misconfigured?**

Probably not; that is the default behavior. The MCP Inspector binds `127.0.0.1` out of the box, and it accepts requests only from the loopback origins for its port. Treat both defaults as security boundaries and not as obstacles, because the Node backend behind the web client spawns processes on your machine.

If you decide to share it anyway, binding one specific non-loopback address is allowed with no opt-in. Binding every interface with `HOST=0.0.0.0` is refused unless `DANGEROUSLY_BIND_ALL_INTERFACES=true` is set. The origin allow-list, configured through `ALLOWED_ORIGINS`, is a separate control from the bind address.